### The mistake of running every custom tool call on arrival

Executing a tool the moment its request appears on a Claude Managed Agents stream is unsafe: it would run calls still awaiting someone's approval, along with calls that were denied outright. A correct Python client holds back until it knows the call's standing. Cleared calls run at once, calls needing a decision run after a yes, and denied calls are skipped while the server replies to them. That standing is carried on the `agent.custom_tool_use` event as `evaluated_permission`.

```python
match event.evaluated_permission:
    case "allow":
        ...  # run now
    case "ask":
        ...  # run after approval
```